Old enough activity turns a local session (one run on a user's machine) into a 404 in the Claude Compliance API. Both `GET /v1/compliance/apps/sessions/local/{session_id}/messages` and `GET /v1/compliance/apps/sessions/local/{session_id}` then reply `Local session not found.` and give no hint that age was the cause. This case requires that all of the session's activity has passed the cutoff, and the cutoff is the retention period applying to the organization that ran the session.